**`Unexpected content type: text/html`**

This text, on the `[error]` line of Claude Desktop's `main.log` that contains a managed MCP server's name and the word `failed`, means the request received a web page with a success status in place of the MCP server's response. The log doesn't record the page. It may be a block page from your network or a website that the entry's **URL** points to. First confirm that **URL** is the MCP server's endpoint. If it is, ask the network team whether a firewall or secure web gateway blocks MCP traffic to that host, and have them allow it if so.